**Q: A colleague told me Cyera's marketers took an event from about 100 sign-ups to over 400 overnight using Claude Cowork. Is that accurate?**

It matches Anthropic's case study, which says registrations went from 105 to more than 400 overnight. Cyera's marketing team runs more than 1,000 events a year, from CISO dinners to DataSecAI gatherings with hundreds of executives. Ahead of a New York event, the team used Claude Cowork for three steps. It queried Salesforce for every tri-state opportunity and contact, built a 3,500-person list matching the target demographic, and reached out to every salesperson and their manager. The outreach described went to Cyera's salespeople and their managers.